MCP tunnels and their certificates have their own credential requirement in the Anthropic Terraform provider (MCP stands for Model Context Protocol). Managing them takes a federation profile, meaning a profile that authenticates through workload identity federation. That profile must have one of two scopes: `workspace:manage_tunnels` or `org:admin`. The rule is the same for the tunnels and for the certificates.